The beta header `managed-agents-2026-04-01` is the one to know when planning work in which an agent revises an artifact until a rubric is satisfied. A team can build that on the Claude API, on Claude Platform on AWS, or on Claude Models on Google Cloud (Anthropic managed), with beta status applying on all three. The header belongs to Claude Managed Agents, and the capability in question is defining outcomes for a session.